A legal operations manager at a software firm hears that Anthropic's lawyers have a working setup for Claude Cowork. He asks whether he can get a copy and whether it will behave like the one Anthropic uses.

He can get the Legal plugin, which is open-source on GitHub alongside Anthropic's other knowledge-work plugins. Anthropic's guide "How teams at Anthropic use Claude Cowork" explains that nothing about it is proprietary: "It's system instructions, not case law."

The public copy is a starting point. The guide says the plugin is generic out of the box and gets good when customized. The version that Anthropic Legal runs internally has the team's playbooks, its risk frameworks and what the team calls the Legal Constitution baked in. To follow that example, the manager would customize the plugin with his own department's playbooks and frameworks.